**Does the order of my catch blocks matter with the Claude API SDKs? I assumed each exception was independent and sorted them alphabetically.**

Order matters in the Java, PHP, and Ruby SDKs, because catching a class also catches its subclasses. The narrower class has to come first. The 429 class shows why: in Java and PHP, `RateLimitException` also catches `EnforcedSpendLimitReachedException`, the class for the error code that the Messages API adds when you reach your monthly spend cap. In Ruby, `RateLimitError` likewise catches `EnforcedSpendLimitReachedError`. A PHP handler in the correct order:

```php
try {
    // Messages API call
} catch (\Anthropic\EnforcedSpendLimitReachedException $e) {
    // spend cap: keeps failing until access resumes
} catch (\Anthropic\Core\Exceptions\RateLimitException $e) {
    // every other 429
}
```

Sort by specificity, from narrow to broad, whatever the names are.